"Work an issue end to end" and "Review a pull request" are two Claude Code prompt library entries with the same prerequisite: the gh CLI authenticated, or GitHub added as a claude.ai connector. The issue prompt is:

```text
read issue #312, implement the fix, and run the tests
```

The review prompt is:

```text
review PR #247 and summarize what changed, then list any concerns
```

Replace the issue and pull request numbers with your own.